**I'd like big plans allowed but only a few agents active at once. Which knob is which?**

Use both constants, since Anthropic's Python orchestration mode example for the Claude API keeps them separate. `MAX_TOTAL_SUBTASKS` limits how many subtasks one Workflow call may queue, while `MAX_CONCURRENT` (10 in the example) limits how many subagents run simultaneously:

```python
subtasks = all_subtasks[:MAX_TOTAL_SUBTASKS]
concurrent.futures.ThreadPoolExecutor(max_workers=MAX_CONCURRENT)
```

For your goal, raise the first and lower the second. If the list gets truncated, the result opens with "(note: N subtasks beyond MAX_TOTAL_SUBTASKS=... were not run; rerun them in a follow-up Workflow call)". The total applies per call rather than per session, and fan-out multiplies token usage. The PHP port runs sequentially and ignores `MAX_CONCURRENT`.